**Appending a new `role: "system"` message to revise guidance**

A new `role: "system"` entry in `messages` is how the Claude Messages API takes a revised instruction partway through a conversation. The earlier system message stays as sent. Editing or removing it invalidates the prompt cache from its position onward. On models with preserved thinking, the same edit invalidates each later thinking block, and the request can return a 400 error. Guidance that covers one turn should be turn-scoped from the start with `clear_at: "next_user_message"` (beta header `mid-conversation-system-clear-at-2026-08-21`) and never removed afterward.

```json
{ "role": "system", "content": "Use British spelling from now on." }
```